**Q: If AI keeps getting better at writing code, does a company like cubic think code review eventually disappears?**

cubic believes it will remain essential. According to Anthropic's case study on the Claude-powered code review platform, the company holds that even as AI becomes more sophisticated, review stays necessary because software development requires collaboration and shared understanding across teams. cubic does expect the work to change, with the traditional boundaries between writing and reviewing code blurring as AI changes development workflows. The case study also noted that AI is enabling more people to write code, including non-developers, and that this increases the need for effective code review tools.